**We're about to turn on SCIM provisioning for Claude Enterprise. Will our existing Admin API scripts for role changes and removals keep working?**

That depends on what your identity provider ends up managing. If it manages roles, which is the case with advanced SSO or advanced SCIM provisioning, role updates through `POST /v1/organizations/users/{user_id}` return 400. If it manages membership through SCIM, removals through `DELETE /v1/organizations/users/{user_id}` return 400, and the identity provider becomes the only place where a member can be removed.

These errors come from the organization's setup and not from the key, so holding the `write:members` scope doesn't get around them. Review each script against your planned configuration, and move the removal step into the identity provider if it will own membership.